A privacy program manager knows her company has written its own rules for when a project needs a formal review. She wonders whether a project that clears those rules can simply go ahead.

Step 2 of the use-case-triage skill, in the privacy-legal plugin of Anthropic's claude-for-legal repository, answers this. Claude reads the company's trigger criteria, called house triggers, under `## PIA house style` in `~/.claude/plugins/config/claude-for-legal/privacy-legal/CLAUDE.md` and applies them. A PIA is a privacy impact assessment.

When the house trigger is met, the classification is at minimum PIA REQUIRED. When it is not met, Claude does not conclude PROCEED (no PIA needed) at that point. It continues to Step 3, the mandatory assessment check, because some activities need a PIA regardless of internal policy. Clearing the company's own rules therefore does not settle her question.